**Three identifiers around a Claude Messages request**

Suppose an analyst at a client company asks a question in your product, and your backend calls the Claude Messages API. Three identifiers are in play, and each has a separate job.

**Your own customer ID** is the key of the company's record in your system. It isn't the value that attributes a request.

**The user profile ID** starts with `uprof_` and names the record that lets Anthropic distinguish this company's traffic. Send it in the `anthropic-user-profile-id` header on every request you make for the company. Read it from your record of the signed-in customer. Accepting it from the customer's client would let one customer send requests under another's profile. Set it once, in a shared place such as your gateway or API client wrapper.

**The person's identifier** is optional. The profile stands for the company, not for the analyst, so when you can identify the individual, also set `metadata.user_id`. That field is part of the request's `metadata` object and is separate from the `metadata` field on the user profile.

This Python SDK call sends the last two, with `profile_id` and `person_id` both taken from your own records:

```python
client = anthropic.Anthropic()

message = client.messages.create(
    model="claude-opus-5-6",
    max_tokens=1024,
    messages=[{"role": "user", "content": "Hello, Claude"}],
    user_profile_id=profile_id,
    metadata={"user_id": person_id},
)
```

Setting `user_profile_id` makes the SDK add the header for you. A Go or C# service uses `UserProfileID` for the same purpose, PHP uses `userProfileID`, Java calls `.userProfileId()`, and the `ant` CLI takes `--user-profile-id`.